Samuel manages twelve engineers who work on a ticketing platform. One senior reviewer inspects every change for vulnerabilities, while others mostly comment on naming and style. How carefully a change gets checked depends on who picks it up.

The Claude Code security review GitHub action evens this out. After it is installed and configured, it triggers whenever a new pull request is opened, reviews the changes for vulnerabilities, and leaves inline comments with concerns and recommended fixes. The result is a consistent security review process across Samuel's entire team, with code checked for vulnerabilities before merging.

He can set it up from the repository's GitHub Actions settings, using the guide at https://github.com/anthropics/claude-code-security-review. His human reviewers keep their role, as the automated review is meant to complement manual code reviews, not replace them.